The built-in browser in Claude Cowork, which opens inside the Claude Desktop app, is kept separate from the browsers that users run themselves. Because of that separation, Claude doesn't see a user's logins when it works there. The exception is in the user's hands: a person can choose to import their logins, and Claude then sees them. Without an import, being signed in to a site in a personal browser doesn't expose that login to Claude.